Cursor pagination is one of two paging schemes in Anthropic's Compliance API. It covers activities, which sort newest first, and chats and chat messages, which sort oldest first. Requests use `after_id` or `before_id`, and responses supply the values as `first_id` and `last_id`. The cursor parameter chooses the page direction, while the endpoint's sort order determines the time direction. For activities, `after_id` therefore leads to older entries.